In a Claude Managed Agents session with subagents, system context added through a `system.message` event goes to the primary thread alone. For that reason, subagent models play no part in deciding whether the event is accepted, and the agent's primary model settles it. A primary model of Claude Opus 4.8 passes whatever the subagents run. With an unsupported primary model such as Claude Sonnet 5, the event is rejected with the validation error `model_does_not_support_mid_conversation_system`.